**The scope key for per-conversation elections**

A scope key is a value that an MCP App's server generates so that supersession elections, in which older widget copies yield to the newest, stay per conversation while the app uses a fixed `ui.domain`. The app has to make its own, because Claude provides no conversation ID in `hostContext` or in the tool-call arguments. One option is a UUID minted once per client connection. The server returns the key in the tool result's `structuredContent`, and the widget appends it to the name of its `BroadcastChannel`.